**I see two dated text editor tools mentioned for Claude, one from April and one from July 2025. Were both added to the Java SDK at once?**

No, the Anthropic Java SDK picked them up in different releases. Version 2.1.0 (2025-06-11) added support for the `text_editor_20250429` tool, along with support for fine-grained tool streaming under the identifier `fine-grained-tool-streaming-2025-05-14`. The July tool, `text_editor_20250728`, was added in version 2.3.0 (2025-08-05). A project on 2.1.0 or 2.2.0 has SDK support for `text_editor_20250429` but predates `text_editor_20250728`, so upgrade to 2.3.0 or later if you want the July version.